A finance manager at a manufacturer types one line into the chat: "Q4 revenue was $512M, margins were 22%." She hasn't said which figures in her board presentation these replace.

The deck-refresh skill, in the pitch-agent plugin of Anthropic's anthropics/financial-services repository, covers this in Phase 1. It tells Claude to use the `ask_user_question` tool to learn how the new numbers are arriving, and it names three cases. A pasted old-to-new mapping, such as "revenue $485M → $512M, EBITDA $120M → $135M", is the clearest. An uploaded Excel file needs Claude to read it and confirm which column is which before trusting it. New values alone, the manager's case, are workable: Claude works out what each one replaces, but must confirm that mapping before touching anything.

The reason is misassignment. A "$512M" that Claude maps to revenue when she meant gross profit is, in the skill's words, "a quiet disaster".